**Q: We picked Amazon Bedrock for Claude Desktop. I thought web search came built in with every provider, so why do I have to set something up?**

Native search varies by provider in Claude Desktop on 3P (Claude Desktop on a third-party provider). Google Cloud and Microsoft Foundry offer native web search. Amazon Bedrock doesn't, so admins on Bedrock add a search provider.

Web fetch has its own limit: in Chat and Cowork, it reaches only the hosts the admin allows. Tell users that search may look different from what they had before and that Claude may only be able to open approved sites.